Forwarding a demand-letter triage to the business lead unmarked, handing it to the counterparty, or attaching it unscrubbed to an insurance tender can each waive protection over the document and its reasoning. The risk exists because the triage records counsel's first-pass view of merit and response posture, which is attorney-client and/or work-product material that belongs inside the privilege circle. This caution appears as the privilege-inheritance notice in the `/demand-received` triage template of the litigation-legal plugin in Anthropic's claude-for-legal repository.